# Code review: a shell script that prepares an existing Cloud KMS key for Claude

Tomás submitted this script to ready a Google Cloud KMS key as a customer-managed encryption key (CMEK) on Claude Platform. The key's full resource name is `projects/acme-sec/locations/us-east5/keyRings/ai-keys/cryptoKeys/claude-key`.

```bash
ORG_ID="org_3F2A9C1E-7B44-4D0A-9E15-62C8A1B0D7F3"

gcloud kms keys update claude-key \
  --project=acme-sec \
  --location=us-east5 \
  --keyring=ai-keys \
  --update-labels=anthropic-org-${ORG_ID}=true
```

**Blocking: the label name is wrong.** Anthropic's verification passes only if the key carries `anthropic-org-<ORGANIZATION_UUID>` with the value `true`. The organization ID is the UUID without the `org_` prefix, and it has to be lowercase. This value breaks both rules. Change it to:

```bash
ORG_ID="3f2a9c1e-7b44-4d0a-9e15-62c8a1b0d7f3"
```

**Fine as written: the other flags.** Project, location, key ring and key name were all read correctly from the resource name. The pull request asks whether the team's current labels will be wiped. They won't: this command leaves existing labels on the key.

**Blocking: the script stops too early.** Labeling is followed by granting Anthropic's service account access to the key. Add the first grant below, then repeat it with `--role=roles/cloudkms.viewer`:

```bash
gcloud kms keys add-iam-policy-binding claude-key \
  --project=acme-sec \
  --location=us-east5 \
  --keyring=ai-keys \
  --member="serviceAccount:anthropic-cmek-client-us@gcp-anthropic-cmek-clients.iam.gserviceaccount.com" \
  --role=roles/cloudkms.cryptoKeyEncrypterDecrypter
```

**Suggestion: automate the Claude half too.** The README tells an admin to finish in the Claude Console. On Claude Platform, the Admin API can script both adding the key and attaching it to a workspace. If that is added later, guard the attach step: an attached key can't be removed or replaced, and Anthropic can't recover the protected data if the key is deleted.